Civic IQ is a listing in the Claude marketplace, found at claude.com/marketplace/plugins/civic-iq. It offers sales intelligence for selling to US state and local government. The listing's summary names four kinds of information: open RFPs (requests for proposals), pre-RFP meeting signals, agency contacts and vendor spend. Pre-RFP signals are projects that agencies discuss in public meetings, and vendor spend is the record of which vendors agencies pay and for what.